Claude for Financial Advisors, according to Anthropic's disclosure for the plugin, supports professional workflows but does not provide investment advice. The disclosure also rules out personalized recommendations, suitability determinations, portfolio allocations, target prices and rankings, along with recommendations regarding any security, investment, financial product, transaction, counterparty or strategy.